# Adoption checklist for Resumable Messages

Work through these four checks before a project turns on Resumable Messages, the Claude Platform feature that resumes an unfinished turn with a resumption token.

**1. Accept the beta status.** The beta header is `resumption-2026-10-08`. Use of the feature falls under your agreement with Anthropic (the Commercial Terms of Service, for example) and under the Beta Services section of the Service Specific Terms.

**2. Find your model in the supported set.**

- Fable: `claude-fable-5-2`, `claude-fable-5-1`, `claude-fable-5`
- Mythos: `claude-mythos-5-2`, `claude-mythos-5-1`, `claude-mythos-5`
- Opus: `claude-opus-5-6`, `claude-opus-5-5`, `claude-opus-5`, `claude-opus-4-8`
- Sonnet: `claude-sonnet-5-6`, `claude-sonnet-5-5`, `claude-sonnet-5`
- Haiku: `claude-haiku-5-5`

**3. Confirm the platform and the entry point.** The beta is offered on the Claude API, Claude Platform on AWS, Microsoft Foundry, Amazon Bedrock, and Claude Models on Google Cloud in both its Anthropic managed and Google managed forms. Bedrock has two limits. AWS GovCloud is excluded, and on `bedrock-runtime` the feature is reachable through InvokeModel but not through Converse.

**4. Audit the recovery code that you already have.** Your client might handle a stop by following steps written for a different feature. Once a request enables Resumable Messages, the Resumable Messages troubleshooting fixes take the place of those steps for the same stop. List every handler that reacts to an unfinished turn, and give each one a branch for requests that have the feature enabled.